**Path A: building from text specifications**

Path A of the design step in the `rfq-to-quote` skill (Anthropic's Claude for Manufacturing plugin) covers written specifications with no drawing, for example "a 4140 bracket, 2 x 1.25 x 0.75 in, one 0.500 in through-bore." It uses the same build as C2, the drawing path, with text replacing the drawing. Each dimension and tolerance is `reading_basis: from_text`, and its `source_ref` names the file and the line or paragraph. Any datum the build needs is `inferred` and shown at Gate 3, the estimator's review. The estimate carries:

```
origin: built_from_text
drawing_revision_priced_to: null
```